**Claude Desktop updates on shared Macs**

Claude Desktop's automatic updates can trigger an administrator prompt on a Mac that several people use, even with the `.pkg` of version 7.37095.0 or later. After an update installs for one standard user, macOS asks the Mac's other standard users for an administrator's name and password before the next update installs. After an update installs for an administrator, or after an administrator enters their name and password at that prompt, macOS asks every standard user. To avoid the prompt in a third-party (3P) deployment, stop automatic updates and deploy each version yourself.